`strictPluginOnlyCustomization` is a Claude Code settings key that blocks skills, agents, hooks and MCP servers from user and project sources. Four sub-keys narrow the block to a single type: `strictPluginOnlyCustomization.agents` covers agents, `strictPluginOnlyCustomization.hooks` covers hooks, `strictPluginOnlyCustomization.mcp` covers MCP servers, and `strictPluginOnlyCustomization.skills` covers skills. The parent key and every sub-key have the Managed scope, so they belong in the managed settings that an organization deploys. A developer's own `~/.claude/settings.json` or a project's `.claude/settings.json` is not a valid place for them.